**Key permissions and GitHub tokens in Managed Agents**

The permissions on a key stored in a Claude Managed Agents (beta) vault define what the agent can do with it: anything the key allows. Set those permissions at the service that issued the key, and grant only what the agent needs. A mounted GitHub repository's token calls for the same care. Code in the sandbox can fetch from and push to the repository with it for the whole session, so use a fine-grained token with minimum permissions and grant write access only if the agent must push.